Keys and access tokens both face limits on reading messages in Enterprise Frontier Safeguards (EFS) on Claude Platform. Neither kind of credential can read a message from a workspace that is, or once was, linked to a user profile. An access token also can't read a message in the organization that carries the traffic of the platform's customers. Each case produces a 404 error, and retrying doesn't fix it.